**Q: I just finished HealthEx setup and expected to ask Claude about my labs right away. Did something go wrong?**

Probably not, because the records aren't available instantly. When you review your provider list and click Access Records, HealthEx starts retrieving your records and preparing them for Claude in the background. That work takes 10-30 minutes, depending on the type and size of the records. Your last step is to click Finish and Return to Claude, and after that there's nothing more for you to do. An email notifies you as soon as the records are connected to Claude, and you can begin your first conversation then.